An error message in a Claude API `tool_result` block works best when it instructs. It should state what went wrong and what Claude should try next. `"Rate limit exceeded. Retry after 60 seconds."` does both, while a generic `"failed"` does neither. The detail supplies the context Claude needs to recover or adapt without having to guess.

```json
{
  "type": "tool_result",
  "tool_use_id": "toolu_01A09q90qw90lq917835lq9",
  "content": "Rate limit exceeded. Retry after 60 seconds.",
  "is_error": true
}
```